**Getting the text so far from live preview deltas in Go**

Joining partial message updates by hand is unnecessary when streaming a Claude Managed Agents session in Go, because the SDK does the assembly. Feed it all streamed events, not only the deltas. On each `event_delta`, ask for the accumulated text using that event's `EventID`. The beta type that does this is `anthropic.BetaManagedAgentsEventAccumulator`, with methods `Accumulate` and `AgentMessageText`. Here `stream` was opened with `EventDeltas: []anthropic.BetaManagedAgentsDeltaType{"agent.message"}`.

```go
var acc anthropic.BetaManagedAgentsEventAccumulator
for stream.Next() {
    event := stream.Current()
    acc.Accumulate(event) // every event
    if event.Type != "event_delta" {
        continue
    }
    preview := acc.AgentMessageText(event.EventID)
    fmt.Println(preview)
}
```